**Group `name` values in Inference hooks are not unique or fixed**

The `name` in each `actor.groups` object labels a group the user is in, but it is neither unique nor permanent. Two groups can have the same name, and a group's name can change. For an AI security server that returns allow or deny verdicts for Inference hooks (available only to Claude Enterprise organizations), this has two effects. A rule matching `Finance` applies to every group called `Finance`. The same rule stops applying to a group once that group is renamed.